Claude Managed Agents migrations to Claude Fable 5.2 or Claude Mythos 5.2 use that product's steps for moving an agent to a new model, not the migration guidance for Messages API code. Beyond the agent's own model, two settings need attention. If the agent has an advisor, set the advisor's `model` to `claude-fable-5-2` or `claude-mythos-5-2`, because a Claude Fable 5.2 executor (the model being advised) needs one of those two. If the agent's `model` object contains `speed: "fast"`, remove it.